**Filtering usage and cost by Claude Science or Claude Meetings**

Narrowing usage or cost figures to Claude Science became possible in Ruby on 2026-12-18, with Anthropic Ruby SDK 2.23.0. Claude Meetings had become an option four days earlier, on 2026-12-14 in version 2.21.0, which also brought chat and session tags to the reports. Both products are selected through the product filter of the usage and cost reports.